Each time he tests the lyric-matching feature of a karaoke app, the developer pastes the same long secret twice: once into a Python file and once into a `curl` command.

The feature relies on embeddings, vectors that capture what a text means, from Voyage AI by MongoDB, a third-party provider that Claude Platform's embeddings guide describes. One environment variable holding the MongoDB Atlas model API key serves both places:

```bash
export VOYAGE_API_KEY="<your model API key>"
```

In Python, `voyageai.Client()` picks up `VOYAGE_API_KEY` automatically. In cURL, the header can reference it as `-H "Authorization: Bearer $VOYAGE_API_KEY"`.

The variable is a convenience and is not required. Python code may hand the key to the client directly:

```python
import voyageai

vo = voyageai.Client(api_key="<your model API key>")
```

With an Atlas key, the `voyageai` package must be version 0.3.7 or later.